**Surely an encryption key either works for our whole Claude organization or doesn't. Why would I test workspace by workspace?**

A key management service (KMS) can allow some workspaces and refuse others that use the same customer-managed encryption key. An AWS key policy that lists workspaces is one way this happens. The Admin API's validate call won't settle it, since validation tests one workspace at most.

So after an `external_key.failed` or `external_key.recovered` event from organization webhooks (beta, Claude API), when validation returns `success`, send a separate Messages API request in each workspace that uses the key. Each request needs an API key that can act in that workspace. Note that a success can also mean that the key stopped working less than an hour ago.